Priya leads revenue accounting at a software company. Every Friday her team opens each newly signed contract, hunts for the terms that drive revenue recognition, and retypes them into a spreadsheet. Unusual deals sometimes go unnoticed until they have already been booked.

Her situation matches contract to ledger extraction, a Claude Academy use case for finance teams working in Claude Cowork. Claude reads the executed contracts and pulls the ASC 606 fields into a revenue recognition (rev-rec) intake sheet. It also flags exceptions before they reach the general ledger (GL). Priya puts the contract PDFs, her intake template and her accounting policy memo in one folder, points Claude Cowork at that folder, and asks for the extraction. She gets back a populated intake sheet and a list of contracts to review before anything is booked.